`#[tokio::main]` is the attribute that lets a program's `main` function await calls to Anthropic's Rust SDK for the Claude API (beta). The SDK offers only an async interface, so Tokio is installed next to it with the `macros` and `rt-multi-thread` features. The function can return `anthropic::Result<()>` and finishes with `Ok(())`.

```bash
cargo add anthropic
cargo add tokio --features macros,rt-multi-thread
```

```rust
use anthropic::Client;

#[tokio::main]
async fn main() -> anthropic::Result<()> {
    let client = Client::from_env()?;
    // await SDK calls here
    Ok(())
}
```